**Can a stored token be retrieved from a vault later?**

No. A developer who saved a Linear API token in a Claude Managed Agents vault and later wants to look up its value will not get it from the vault. Vaults hold credentials so that sessions can authenticate with them, and they do not serve as a place to view secrets again. The term for this behavior is write-only, and it applies to credentials added with `vaults.credentials.create()`.